Workspace Admin, Workspace Limited Developer, and Workspace Developer each let the holder create personal API keys scoped to that workspace, plus legacy workspace keys in it. Someone with the organization user role on Claude Platform gets a Developer API key this way:

1. Open the API keys page in the Claude Console (`platform.claude.com/keys/api-keys`) and click **Create key**.
2. If the dialog first offers other ways to connect, click **Somewhere else**.
3. Set **Scope** to the workspace where you hold the role.